An administrator who wants to limit Claude Tag's Git operations and API requests on GitHub, in an environment hosted by Anthropic, does so through the repositories that Claude can use. Web search is a separate case: it executes on Anthropic's servers, so no network setting governs it. Neither kind of request is allowed or blocked by a Bundle's host rules. Those rules are the domain entries of the beta, Claude Enterprise-only Claude Tag API, and both cases sit outside their coverage.